Amara wants Claude Code to refactor a reporting module on one branch while it fixes a login bug on another. Her current habit is to flip between branches in a single folder, finishing a bit of one job before returning to the other.

Git worktrees let her run both jobs side by side. A worktree is a separate directory that git creates for an individual branch. Since each Claude Code session is tied to a directory, two worktrees give her two places to run parallel sessions. She creates one worktree for the refactor branch and one for the bug-fix branch, then runs `claude` in each directory. Each session sees the files of its own branch. When she later opens the `/resume` picker, it shows the current worktree's sessions by default, and keyboard shortcuts widen the list to other worktrees.